A financial analyst's laptop was rebuilt over the weekend. IT had exported his Claude Office add-in data beforehand with the claude-for-msft-365-install plugin's export script. He now wonders whether to send the folder to Anthropic so his old chats can reappear in Excel, or simply delete it.

Neither is the answer. Anthropic support cannot restore an export into the add-in, and there are no published steps for loading an export back in. The data lived in browser storage on his own machine, and Anthropic does not back it up.

He should still keep the export, because it is his copy when the data on the device is lost. The folder contains conversation text and the add-in's sign-in credentials, so it belongs somewhere only the people who need it can read.